**From a memory store's display name to its directory**

"Demo Memory" turns into `demo-memory` when Claude Managed Agents sanitizes a memory store's display name for the filesystem. Capital letters drop to lowercase, and any consecutive stretch of characters that aren't letters or digits collapses to one hyphen. The result, called a slug, names the directory where the session's sandbox exposes that store, a persistent document collection in beta. That directory sits under `/mnt/memory/`, giving `/mnt/memory/demo-memory/` for this example. The mount doesn't apply on Amazon Bedrock, which uses service-run memory tools.